Agreeing to the terms for the beta Enterprise Frontier Safeguards on Claude Models on Google Cloud (Anthropic managed) can happen in one of two places. Start at platform.claude.com/settings/programs, the Claude Console's Programs page, and look at the **Enterprise Frontier Safeguards** card. The fallback, used when no acceptance button shows there, is the Verification Portal, reached from that page through **Open Verification Portal**. Confirming the program requirements may come before acceptance in the portal. In both places the control to click is labeled **Accept terms**.